A QA lead is drafting the pass criteria for changes that AI agents will make to a legacy codebase. Her first draft includes "a senior engineer looks it over," and she is unsure whether that belongs.

Anthropic's guide "How to prepare for AI-driven code modernization projects" (September 23, 2026) calls this set of criteria the certificate: the conditions or tests that every modernization change must meet. It advises picking the conditions that give the strongest cumulative evidence that a change is correct against the target, the end state of the modernization. Each condition should be checkable without a human in the loop, which rules out her draft item as a certificate condition. The reason is that the agentic workflow, a custom Claude Code dynamic workflow, can then iterate on a change until it meets the certificate, or flag the change for human review if it cannot.